Tomás is writing a small internal client for his university's administration tools. He has to model the records that come back when he asks which people are in an access group, and he wants his data class to carry the same name that Anthropic gives those records. He also needs to tell his team whether the call is a beta one.

The call he needs is List RBAC Group Members, `GET /v1/organizations/rbac_groups/{rbac_group_id}/members`, where an RBAC Group is a role-based access control group. The Claude API reference places it among the beta organization endpoints, and every item in the response's `data` array has the type `BetaRBACGroupMember`. Tomás names his class after that type and marks the integration as beta in his team notes. He also records one condition: the RBAC Groups API works only for Claude Enterprise organizations.